`client.beta.messages.create` is the Python SDK call for a Claude API request that a linked customer pays for under Linked billing (beta). It takes the beta name, the customer's profile ID and the billing policy:

```python
message = client.beta.messages.create(
    model="claude-opus-5-6",
    max_tokens=1024,
    messages=[{"role": "user", "content": "Hello, Claude"}],
    betas=["user-profiles-billing-2026-10-01"],
    user_profile_id="uprof_01HV9Z",
    billing_policy={"type": "billing_policy", "bill_to": "user_profile"},
)
```

Running this against a test customer, a second organization of your own, spends real money, exactly as it would for any customer.